**A large file was skipped in the move to Claude**

A file missing after you add Claude Science app projects to Claude may have been too big. Check it against two thresholds: 30 MB covers most images, some other files and the Free plan, and 250 MB is the general ceiling. A file that fits yet was still left out for size should come over when you add your work a second time. For some skipped files, attaching them to a chat on their own is an option.